To find which domain got a Claude Managed Agents request rejected, read the start of the error message. It gives the list name followed by a zero-based index, so `allowed_domains.0: IP addresses are not supported...` points at the first allowed domain. Four kinds of request can fail this way when a `web_search` or `web_fetch` domain list is malformed: creating an agent, updating an agent, and creating or updating a session with `tools` included. The response in each case is a 400 `invalid_request_error`.